Lena works on Windows and her pairing partner Sam uses a Mac. Both believe they installed the error-checking program for their TypeScript project, and they want to be sure Claude Code can actually find it before going further.

That program is the language server binary that a Claude Code code intelligence plugin launches. It must be on the `PATH` of the shell from which `claude` is started. Sam can check with:

```
which typescript-language-server
```

Lena does the same in PowerShell:

```
Get-Command typescript-language-server
```

Each of them should run the check in the shell they use to start `claude`. If the binary turns out to be missing, the plugin's README gives the command that installs it. For their plugin, `typescript-lsp`, that command is `npm install -g typescript-language-server typescript`.